A first grader, a fourth grader and a tenth grader finish a science lesson in different ways under Anthropic's lesson-planning guidance. The first grader, in the K–2 band, draws or responds to an oral prompt. The fourth grader, in 3–5, applies the day's findings to explain a small phenomenon that differs from the one investigated. The tenth grader, like all students in grades 6–12, revisits the opening quick-write and judges which evidence changed their thinking. These are the exit ticket formats of the `k12-lesson-plan-creation` skill in anthropics/k12-teacher-skills.